A news aggregator summarizes articles concurrently and needs to adjust its HTTP layer. The developer's first draft hands `AsyncAnthropic` a client built directly from the HTTP library, copied from an older project that imported `httpx`.

The Anthropic Python SDK ships its own classes for this: `DefaultHttpxClient` and, for async code, `DefaultAsyncHttpxClient`. They are preferred over a raw `httpx2.Client` because they preserve the SDK's default timeouts and connection limits. A client from the `httpx` package must never be used. Since version 1.0 the SDK is built on `httpx2`, and `httpx` objects are rejected or fail at request time.

The synchronous form looks like this:

```python
from anthropic import Anthropic, DefaultHttpxClient

client = Anthropic(
    http_client=DefaultHttpxClient(proxy="http://my.test.proxy.example.com"),
)
```

The aggregator, being async, uses `DefaultAsyncHttpxClient` as its custom client.